**Q: PHP developer here, helping colleagues on Java, C# and Rust. We were told to give each Claude fallback entry a null speed. What does that look like in those SDKs?**

A: A fallback entry names the model that takes over a refused request, and the four Claude SDKs express a `null` speed on it like this:

- **PHP:** `BetaFallbackParam::with(model: $model)->withSpeed(null)`
- **Java:** `.speed(Optional.empty())`
- **C#:** `new BetaFallbackParam(model) { Speed = null }`
- **Rust:** `Nullable::Null`

Use these forms rather than skipping the field. With client-side fallback, a `null` speed takes `speed` out of the retry, while an omitted one retries a fast mode request at `"fast"`. With server-side fallback, `null` gives standard speed under the `server-side-fallback-2026-07-01` beta, but `server-side-fallback-2026-06-01` treats it as not set.